An eval case that passes on every configuration can be telling a team nothing. That happens when the behavior under test appears only after a busy first turn with several tool calls, or after an earlier contradiction in the session, yet the case begins from a clean state. The fix is to build the failure's preconditions into the case along with the task. Ali Shazal and Matthew Koen make this point in Anthropic's September 2, 2026 commerce agents guide, which says most teams fail to properly test the injected state.